The head of a robotics lab needs a robot to work around one particular factory machine and lacks enough training data for that setting. Custom Universe, which placed third at Anthropic's Claude Opus 4.8 Build Day hackathon in June 2026, is aimed at labs like this one, which need large volumes of synthetic data to train robots for specific tasks and settings. A lab can scan the machine, drop it into a 3D scene and generate data to fine-tune a robotics model for that exact environment. Such setups usually mean hiring physicists and engineers to handle physics and collision geometry; Custom Universe lets users arrange a scene by dragging objects instead. Precise placement, like nudging an object 30 centimeters across a kitchen counter, was a planned addition as of June 2026.